**I'm new to the admin side of Claude Enterprise. In the spend report, a project I know by name is listed as "Private project." Why would that be?**

One likely reason is that the project is on the new version of Claude projects (beta). Those projects show as "Private project" in the Spend by project section of Organization settings > Usage, the page where spend can be grouped by project tag. Project tags are the Enterprise beta feature for labeling projects with your own cost codes.

The other reason is that the project really is private. Names of private projects appear as "Private project" on that page and in its CSV export, while the Analytics dashboard, the Analytics API, and the Compliance API still show private projects' real names.